Greg sends a lot of letters demanding payment for his small-contractor clients. He finishes the solo questions while setting up Anthropic's claude-for-legal litigation-legal plugin and notices that Claude never asked how firm those letters should sound or how long recipients get to respond.

The omission is deliberate. The solo path of the `/cold-start-interview` skill, which writes the plugin's practice profile, does not ask about demand-letter practice, because demand posture (tone, time limits, marking and signer) is set per matter, not per practice. For a solo, the question of who signs answers itself, since Greg signs. Tone, marking and timing depend on the specific dispute. Those questions come later, when Greg uses `/litigation-legal:demand-intake`, which asks about them when it drafts a letter for a particular matter.